Search, run code, and search once more if something turned out to be missing: that sequence is the typical flow of one common Claude Platform agent. The last step is conditional, taken only when the initial round of searching and computing reveals a gap. The middle step needs no sandbox on the developer's side, since the code runs on the server side. The agent in question is the research agent, made from the web search tool and the code execution tool.